**Looking for a parallelism option among the toolset settings**

A developer scanning the constructor options for a way to run several browser actions at once won't find one. `configs`, `confirm`, `url_policy`, `file_policy` and `tool_configs` (Python names) set other things, and no setting elsewhere changes it. Calls addressed to a single toolset always run one after another. That is a stated limitation of Claude's beta browser and computer toolsets in the Python and TypeScript SDKs.